**A federation rule remains enabled after `terraform destroy`**

When a federation rule is still enabled in a workspace even though Terraform destroyed the per-workspace resource, check whether the rule has `applies_to_all_workspaces` set to `true`. A rule configured that way stays on there. For other rules, the Anthropic Terraform provider's destroy disables the rule in that one workspace. The organization resource that behaves this way is `anthropic_federation_rule_workspace`.